A security team at an e-commerce company wants one audit report showing Claude users alongside the add-ons installed for them, with the add-on files attached for inspection. The developer's draft requests a separate key for each data set.

The `read:org_audit` scope was made for security-audit integrations like this one and is read-only. A key that carries it can call every `GET` endpoint of the Plugins API, including the archive download at `GET /v1/organizations/plugins/{plugin_id}/versions/{version}/content`. The same key also reaches the read endpoints of User management and the Compliance API.

Two things stay out of reach: writes of any kind, and marketplace validation, which checks marketplace content before it is connected. If the report later needs validation, the key needs `read:plugins` or `write:plugins`. The Plugins API works for Claude Enterprise organizations only, not for Claude Console organizations or those with HIPAA readiness enabled.